**Why a status code doesn't always predict a retry in Python**

A 5xx response is normally retried by the Anthropic Python SDK, yet the status is not the final word. A Claude API response can state directly whether another attempt should happen, with a value of `true` or `false`, and the SDK obeys that statement in place of the status. The header carrying it is `x-should-retry`. How long the SDK pauses between attempts comes either from a short exponential backoff or from the wait given in the `retry-after` header.